**My Claude Code marketplace is called "Team Tools" and validation fails. What's wrong with the name?**

The space is the problem. `marketplace.json` is the file that defines a Claude Code plugin marketplace, and `claude plugin validate <path>` sorts its problems into two levels, Error and Warning. A space in the top-level `name` is an Error, printed as `Marketplace name cannot contain spaces. Use kebab-case (e.g., "my-marketplace")`. Rename it to `team-tools`.

Other basic name mistakes are Errors too. An empty `name` prints `Marketplace must have a name`. A name that includes `/` or `\`, includes a `..` sequence, or is exactly `.` prints `Marketplace name cannot contain path separators (/ or \), ".." sequences, or be "."`.